**Q: I asked Claude for a competitor's ads through QuickDesign and the brand search found nothing. What is Claude supposed to do next?**

The QuickDesign skill, published in the claude-plugins-community repository, has a reference rule for exactly this case: `quickdesign spy brands --search "<X>"` comes back with no results from Spy Brands, QuickDesign's competitor ad library. The rule gives Claude three steps. First, Claude uses AskUserQuestion to confirm that you want the brand added. Second, it works out the brand's Facebook page by scraping the brand's homepage, then trying a web search, and finally asking you if both fail. Third, it registers the brand:

```bash
quickdesign spy add <fb-input>
```

Here `<fb-input>` is whatever identifies the Facebook page. The confirmation comes first, so nothing should be registered until you agree.